A product manager at a regional credit union has a loan application screen that feels cluttered. Tomás wants it reworked, with two conditions. The result has to stay within the design system his team already uses, meaning its shared set of interface styles and components, and he needs to show the designers where each change came from.

The Mobbin plugin in the Claude marketplace addresses both conditions. Its listing says that it includes two things: the Mobbin MCP, and a skill that redesigns a user's screen. According to the listing, the skill works from patterns that real apps ship, produces the redesign in the user's own design system, and supplies the references behind every change. For Tomás, that means a reworked loan screen in the credit union's design system, with references to bring to the design review. The plugin is listed at claude.com/marketplace/plugins/mobbin.